To verify an incoming Claude Managed Agents webhook in Java, start from two parts of the HTTP request: the untouched body and the headers as a `Map<String, List<String>>`. The map is converted to the Anthropic Java SDK's `Headers` type, and both parts are packed into `UnwrapWebhookParams`, the argument of the beta call `client.beta().webhooks().unwrap`.

```java
import com.anthropic.core.UnwrapWebhookParams;
import com.anthropic.core.http.Headers;

var headers = Headers.builder().putAll(requestHeaders).build();
var webhookEvent = client.beta().webhooks().unwrap(UnwrapWebhookParams.builder()
    .body(rawBody)
    .headers(headers)
    .build());
```